# The Deletion Test: What Each Line of an `ant apply` Workflow Prevents

One way to understand a GitHub Actions workflow for `ant apply` (`ant` CLI 1.30.0 or later, which syncs Claude API resources with files) is to ask what happens without each line. `claude-lock.json` is the lockfile that the job updates and pushes back to `main`.

| Line | Result of removing it |
| --- | --- |
| `paths-ignore: [claude-lock.json]` | The push trigger no longer excludes the lockfile commit, which this filter keeps from starting the workflow again. |
| `concurrency: ant-apply` | Applies can overlap. The CLI blocks a second run only for the same user on the same machine with the same lockfile. |
| `environment: agents-prod` | The environment's protections (required reviewers, main only) no longer apply. Naming it is also what makes the identity token's `sub` claim `repo:<owner>/<repo>:environment:agents-prod`, the value that the federation rule's `subject_prefix` matches. |
| `contents: write` | The job loses the permission it uses to push the lockfile commit. |
| `ref: main` under `actions/checkout@v5` | A queued run is no longer pointed at the tip of `main`, where the previous run's lockfile commit is. |
| `if: always()` on the commit step | A partly failed apply doesn't get its lockfile committed. |
| `git pull --rebase` before `git push` | The push is rejected when `main` has moved during the apply. |

The commit step that the last two rows belong to runs these commands:

```bash
git diff --quiet claude-lock.json && exit 0
git config user.name "github-actions[bot]"
git config user.email "github-actions[bot]@users.noreply.github.com"
git commit -am "Update claude-lock.json [skip ci]"
git pull --rebase
git push
```

Its first command ends the step early when the lockfile hasn't changed.